The PKCE (Proof Key for Code Exchange) flow, as the zoom-oauth skill of the partner-built Zoom plugin for Claude lays it out, begins on the client. The app generates a random `code_verifier` and creates `code_challenge = SHA256(verifier)`. It sends the challenge to Zoom's `/authorize` endpoint and gets an authorization code back. Next it sends the `code_verifier` to `/token`. Zoom verifies that SHA256(verifier) equals the challenge, and then returns the access token.